**No reboot needed after editing `synthetic.conf`**

Having added the `mnt` line on a Mac that will run a Claude Managed Agents self-hosted worker with memory stores (beta), you can bring the link into existence right away. Success looks like this in `ls -ld /mnt /mnt/memory`: line one finishes with `/mnt -> System/Volumes/Data/mnt`, and line two names the worker's user as owner of `/mnt/memory`. With both confirmed, the worker may be launched. The tool that creates the link is `apfs.util`:

```bash
sudo /System/Library/Filesystems/apfs.fs/Contents/Resources/apfs.util -t
```